`/users` and `/users/{userId}` are the two paths for core user management in the Zoom Users API, as listed by the partner-built Zoom plugin in Anthropic's knowledge-work-plugins repository. The first path lists users with GET and creates users with POST. The second gets, updates or deletes one user with GET, PATCH or DELETE. Each line below ends with the operation ID, the name given to that operation.

```
GET    /users           users
POST   /users           userCreate
GET    /users/{userId}  user
PATCH  /users/{userId}  userUpdate
DELETE /users/{userId}  userDelete
```